**Troubleshooting: a Claude Tag Bundle's repositories don't match the pipeline**

These entries cover the Claude Tag API (beta, Claude Enterprise organizations only). A Bundle gives Claude access to GitHub repositories wherever it's attached in Slack. It has a write access list, `repositories`, and a read-only list, `read_only_repositories`.

*Symptom: the pipeline set the lists yesterday, and today they're different.*

Someone may have edited the Bundle in claude.ai. There is no way to lock these lists, and limiting manual changes in the organization doesn't stop people from editing them there. Between an API update and a claude.ai edit, the more recent one takes effect. Repository changes record an event in the Claude Tag Activity Feed, so that feed is a place to look for the change. Read the lists again before sending another update, because an update drops any repository missing from a list that you send.

*Symptom: a new repository can't be added.*

Check whether yours is one of the organizations with restricted changes, which aren't able to add repositories to a Bundle. An organization that stores its data outside the US falls into this group. Also confirm the ordinary prerequisites: the Enterprise Admin API key needs `write:claude_tag`, and the repository has to sit in a connected GitHub organization where Claude's GitHub App reaches it.

*Symptom: one particular Bundle can't be changed through the API.*

Certain Bundles aren't changeable through the Claude Tag API. Open such a Bundle in claude.ai and make the edit there.